An airline's rebooking agent starts with lookup tools only. Once the traveler confirms a flight, the code regenerates the tool list to include a payment tool. A second feature lets travelers correct the departure date in their first message, and the code overwrites that message. Both run on a Claude model with preserved thinking.

Each feature carries the same risk. On models with preserved thinking, rebuilding the tools mid-conversation or editing an earlier message invalidates every thinking block (Claude's returned reasoning) that comes after the change, and the Claude API request can get a 400 error.

The safe pattern is an append-only history. The corrected date goes in as a new message at the end instead of overwriting the old one, and the tools are not rebuilt. Mid-conversation system messages and server-side context management are the recommended alternatives to such edits.